As a high-volume agent on Claude Platform grows, certain milestones suggest which context technique to adopt next. At the outset, its tool definitions get prompt caching to cut repeated cost. Reaching 10 or more tools, or noticing heavy baseline context usage, is the cue for tool search and its on-demand definitions. Conversations long enough to make early results irrelevant call for context editing to remove them. Recurring chains of small tool calls that could run as a single batch make programmatic tool calling worth considering.